Malformed user profile IDs produce a `400` on two cloud platforms that offer Claude. A user profile ID is the value that attributes a request to an end customer. Claude Models on Google Cloud (Google managed), where the ID travels in the `anthropic-user-profile-id` header, rejects a malformed one with that status. Amazon Bedrock, where the ID goes in the request body, returns the same status, and it does so on the requests that can carry a user profile ID.